Re-forecasting monthly means returning to the same driver model again and again, and it helps if the model, memory and scheduled runs all stay together between cycles. With Claude, you get that by taking the folder you gave it access to in the Claude desktop app, where your forecast files live, and creating a project from it.